"Tier by risk" is a Claude Enterprise group pattern built from a small number of groups that cut across departments according to how sensitive the work is. It suits a regulated function that needs at least one control, usually connectors, governance or visibility, set tighter than its parent department. The tradeoff is that an everyday control varying by department has no group shaped for it.